The declined turn left by a Claude streaming refusal, where a safety classifier stopped the response in progress, influences everything after it in the conversation. Later requests to the same model keep getting refusals for as long as that turn remains in the history. An app takes two steps on a refusal: it puts a message in place of the partial text, and it takes the declined turn out of the history.